A municipal recycling-hotline bot loses one of its towns. The town had three workspaces tied to its record; the developer shut down the two busy ones, forgot the third, and now can't get the record removed.

The API on Claude Platform refuses to delete a user profile while any workspace linked to it remains unarchived. All three must be archived, each by following the steps for an attached user profile. For this Enterprise Frontier Safeguards (EFS) customer, the third workspace deserves a look before that happens, because archiving can't be undone and its files and message batch results can't be downloaded or deleted afterward. Requests carrying the profile ID should already be stopped and open Safety Cases closed. If a bucket was attached, the API keeps refusing the delete until 3 hours have passed.